A finance lecturer wants a worked recipe for the return that shareholders require from a stock, with each input named precisely enough that her students know what to look up.

She can borrow the one in the `dcf-model` skill, part of the model-builder plugin in Anthropic's financial-services GitHub repository. The skill calculates cost of equity with the capital asset pricing model (CAPM):

```
Cost of Equity = Risk-Free Rate + Beta × Equity Risk Premium
```

The risk-free rate is the current 10-year Treasury yield. Beta is the 5-year monthly stock beta measured against a market index. The equity risk premium is 5.0-6.0%, a range that the skill calls the market standard. The result is needed because cost of equity is one of the two components of the weighted average cost of capital (WACC), the rate that the skill uses to discount projected cash flows.